**For a cost spreadsheet: does thinking between tool calls go in the input column or the output column?**

Put it in both. Interleaved thinking is the reasoning Claude does after a tool returns and before its next call or answer. A round of it is billed as output when Claude produces it, and from then on it is billed as input for what remains of the turn.

Take a Claude Opus 5.6 agent that thinks, fetches a product record, thinks again, fetches a supplier record, and answers. The thinking after the product record is charged as output first, then as input while the turn continues. A spreadsheet that counts thinking only as output will come in low for tasks with many tool calls.